A coding assistant built on the Claude Messages API starts in a read-only planning phase and gains file-editing abilities once the user approves a plan. The developer implements this by rebuilding the `tools` array at the switch, then notices that the whole conversation misses the prompt cache on that request.

The miss follows from ordering. The `tools` array comes first in the cached prefix, so any edit to it invalidates the cache for the entire conversation.

Mid-conversation tool changes solve this by changing which tools are usable between turns while the prefix stays intact. The developer declares every tool in `tools` once, then offers or withdraws tools with `tool_addition` and `tool_removal` blocks in a `role: "system"` message. The feature is in beta on the models that support mid-conversation system messages, such as claude-opus-5-6, and needs the `inline-tools-2026-09-15` or `mid-conversation-tool-changes-2026-07-01` beta header.